**Our members don't have Claude Enterprise access yet, so I figured measurement can wait until there's data. Right?**

You may not be able to measure adoption yet, but you can decide what you'll measure now. Draft your pace goal, which says which groups should be active by when and what counts as on track versus behind. Pick the one group you most expect to lag, and decide in advance what a flat number there would prompt you to do first. Then bring the draft to your stakeholders and finalize the checkpoints with them rather than alone, since unit leaders own what their teams can absorb. After members are in and the dashboard has signal, read it against that goal.